**I'm finishing my first notebook for the Claude Cookbooks and I've never written a wrap-up for one. What is supposed to go in it?**

Four things, according to the cookbook-audit skill that Anthropic's claude-cookbooks repository uses for notebook reviews. Begin with a recap that maps back to the learning objectives, the "you'll be able to..." points stated in the introduction. Next comes a summary of what was accomplished, covering the key points. Third is application guidance, which tells readers how to apply the lessons in their own context. Last are next steps, meaning related resources or ideas to pursue. The skill lists all four under "Must include" for the conclusion, even though the Conclusion section as a whole is marked "Recommended".